Elena has become the person her team asks about Claude Code. One afternoon a colleague posts, "What about security and data handling?" and Elena starts piecing together a reply from memory so that the question doesn't sit unanswered.

The Claude Code champion kit, a guide for engineers who help their colleagues adopt Claude Code, handles this question differently from ones about prompts or features. A champion should refer it to the organization's administrator. The organization's deployment and data-handling policy is already configured, and champions should not improvise this answer.

Elena deletes her draft and tells her colleague that their administrator is the right person to ask. As follow-up resources for more depth, she can also offer the Security and Data usage pages for Claude Code.